The `diagnostics` object is the opt-in for cache diagnostics, a generally available feature of the first-party Claude API that needs no beta header. Amazon Bedrock and Vertex AI do not support it. Claude Platform on AWS and Microsoft Foundry are unconfirmed, because the feature's docs page does not list them, so an application should test there before it depends on cache diagnostics.